**Q: I'm new to all this. If I add the Polar Analytics plugin, what sort of questions could I ask Claude about my store?**

Polar's pitch on the Claude marketplace listing is "Turn Claude into your data analyst." The listing says that you can get answers on ROAS, CAC, top-performing SKUs and profit margins, and it adds "and more," so those four are examples and not the full range. A question such as which SKUs perform best, or what your profit margins look like, fits that description. Polar also makes a claim about where the answers come from: they are grounded in consistent, reconciled data instead of raw API pulls. The reconciled data is drawn from the sources a brand connects to Polar Analytics, such as Shopify, Meta, Google and Klaviyo.